**Exit codes `4` and `12` of the MCP Inspector CLI**

Exit code `4` means the MCP server was unreachable because of DNS, a refused connection, a timeout or `fetch failed`. It also covers a Server Card, the JSON description of a remote server passed with `--server-card`, that couldn't be fetched (`server_card_unavailable`). Exit code `12` (`fetch_refused`) means the MCP Inspector CLI's destination guard refused a URL: a link-local or cloud-metadata address, a non-http(s) scheme, or a redirect it won't follow. Unlike `4`, a retry repeats a `12`.